**Design note: what persists in a Managed Agents chat service**

This note covers a chat front end built on Claude Managed Agents that uses event deltas (beta) to show the agent's text while it is being generated. Deltas are previews; the buffered `agent.message` event, emitted when a model request completes, is the authoritative reply.

**Deployment targets.** The service may run against the Claude API, Amazon Bedrock, Claude Platform on AWS, or Claude Models on Google Cloud (Anthropic managed). Event deltas carry beta status on all four.

**Session state.** A session is a stateful resource, and its transcript stays stored until the developer deletes it. Removing old conversations is therefore an explicit step for the service.

**Recovery path.** The design relies on stored history to survive network failures. When a stream breaks during a preview, the client opens the stream again and lists the event history with `GET /v1/sessions/{session_id}/events`. Every buffered event emitted during the outage is in that list, among them the `agent.message` that the interrupted preview was leading up to. The client replaces its partial text with that message.

**Data handling status.** Managed Agents is not eligible for zero data retention (ZDR), with the single exception of self-hosted Managed Agents under Legacy ZDR. It is not eligible for HIPAA either. The HIPAA status reaches every Managed Agents sub-feature, event deltas among them. Both statuses cover `/v1/agents`, `/v1/sessions` and `/v1/environments`, which includes the session streams and history calls that this service makes, since those paths fall under `/v1/sessions`.